Two Anthropic packages showed up when a freelance contractor searched npm, and he has two jobs to match them to. One client, a publisher, calls Claude directly at api.anthropic.com. The other, a retailer, reaches Claude through its Microsoft Azure setup.

The choice follows the route that the requests take. The retailer's project needs `@anthropic-ai/foundry-sdk`, the Anthropic SDK for Microsoft Foundry, because that TypeScript library is made for using the Claude API via Microsoft Azure AI Foundry. The publisher's project needs `@anthropic-ai/sdk`, which is the package for the direct Claude API at api.anthropic.com. In the retailer's repository he therefore runs:

```bash
npm install @anthropic-ai/foundry-sdk
```